**`seps/TEMPLATE.md`: structure of an MCP SEP**

`seps/TEMPLATE.md`, in the modelcontextprotocol/modelcontextprotocol repository, gives the structure of a Model Context Protocol (MCP) Specification Enhancement Proposal (SEP). A preamble comes first, followed by seven sections:

1. Abstract, of about 200 words
2. Motivation
3. Specification
4. Rationale
5. Backward Compatibility
6. Security Implications
7. Reference Implementation